**Planning and tracking YouTrack work from Claude**

Someone who keeps issues and knowledge base articles in YouTrack may want Claude to locate an issue and summarize it, create or update work, or record time spent. Handling assignees, links, tags and comments falls under the same need, as does searching or revising knowledge base articles. The Claude marketplace covers these jobs with one plugin, named YouTrack, whose listing carries the line "Plan and track work in YouTrack." One condition applies on the YouTrack side: automatic OAuth client registration is required.